The harness / infra bucket in `/claude-api hillclimb` collects eval cases that errored before the model produced anything that could be scored. Typical causes are an auth failure, a timeout, a rate limit or a problem in environment setup. Editing the content of the Claude-powered app is not the answer for these cases. The harness that runs the eval is what gets fixed, and until that fix is in, the errored cases are left out of the denominator when the score is computed.